A Ruby newsletter editor loads saved chat turns as hashes and hands each one to a constructor as a single argument. The developer is moving to v2 of the Claude API Ruby SDK (API version `2026-10-21`) and needs that loader to keep working.

`Anthropic::MessageParam.new` survives in v2 and returns an instance of the class for the given role. It takes keywords only, so the hash must be expanded with `**`. It raises an `ArgumentError` when `role:` is missing or isn't one of the three roles (user, assistant, system). Where the role is known in advance, the role's class can be built directly with no `role:`.

```ruby
Anthropic::MessageParam.new(role: :user, content: "Hello, Claude")
Anthropic::MessageParam.new(**hash)
Anthropic::UserMessageParam.new(content: "Hello, Claude")
```